**Three groups of tools in the Pine Labs One connector, compared**

Listed as "Pinelabs one" in the Claude plugin marketplace, the Pine Labs One connector joins Claude to a merchant's authenticated Pine Labs account. Its stated purpose is viewing transactions, settlements, stores, POS (point-of-sale) support and PineAI workflows from that merchant account. Most of the tools on its listing can be sorted by subject into three groups.

| Subject | Listed tools include |
|---|---|
| Transactions, settlements and payouts | `getLastTransactions`, `getSettlementList`, `getSettlementByUtr`, `getPayoutSummary` |
| Merchant, store, terminal and support data | `getMerchantOverview`, `getStoreList`, `getStoreDetails`, `getStorePerformance`, `getPosTerminals`, `getIssueCategories`, `getTicketStatus` |
| Agents, chat sessions and schedules | `createAutonomousAgent`, `enableAgent`, `getAgents`, `createChatSession`, `getSessionMessages`, `createSchedule`, `deleteSchedule`, `getScheduleCount`, `getScheduleRuns`, `getRunHistory` |

The names show a clear difference between the groups. All four tools in the first row begin with `get`, and so do all seven in the second. The third row is the largest, with ten tools, and it is the only one with other verbs: three names begin with `create`, one with `enable` and one with `delete`, while the other five begin with `get`.

Subjects are also covered to different depths. Settlements have two tools, `getSettlementList` and `getSettlementByUtr`, while payouts have one, `getPayoutSummary`. Stores have three, for the list, the details and the performance. Schedules have four names that mention them: `createSchedule`, `deleteSchedule`, `getScheduleCount` and `getScheduleRuns`.